A podcast show-notes generator ran fine on Sonnet 4.6. The morning after its developer pointed it at Sonnet 5, every job came back with a 400. The TypeScript request still held this line:

```typescript
thinking: { type: "enabled", budget_tokens: 8000 },
```

`budget_tokens` is the Claude API's fixed token budget for extended thinking, and its status depends on the model. On Opus 4.6 and Sonnet 4.6 it is deprecated. On Fable / Mythos 5/5.1/5.2, Opus 4.7+ and Sonnet 5+ it is removed, and a request that sends it gets a 400 error. The move from Sonnet 4.6 to Sonnet 5 crossed that line. The repair is adaptive thinking, which is the recommended mode on both the old and the new model:

```typescript
thinking: { type: "adaptive" },
```